A build engineer named Sofia wants her pipeline to keep a readable record of each plugin test. She expects to have to zip up a folder of stylesheets and scripts so that the page still displays later.

With `claude plugin eval`, the Claude Code command (v2.1.269 or later) that runs a plugin against test cases and scores them, one file is enough. The `report.html` that it writes is a single self-contained file and makes no external requests. Sofia can attach it to the CI job as it is, and a colleague can open it straight from disk.

By default the file lands in `<eval dir>/results/<timestamp>/`. A fixed output directory makes it easier for the job to find:

```bash
claude plugin eval . --trust-plugin --output-dir eval-output
```

The `--trust-plugin` flag skips the first-run trust prompt and is only for a plugin that Sofia would run on her own machine.